**Reading which managed sources a Claude Code session resolved**

Managed settings can reach Claude Code from several places, and the OpenTelemetry event `claude_code.managed_settings_resolved` (Claude Code v2.1.274 or later) records which ones a session found. The event's `managed_settings.trigger` attribute says why it was sent: `"startup"` marks the event at session start, `"change"` marks a later shift in the managed settings or the policy helper's state, and `"refused"` marks a session that a managed settings policy stopped.

The attribute `managed_settings.sources` is an array of strings ordered from highest priority to lowest. Five kinds of source can appear in it. `"remote"` stands for server-managed or gateway-delivered settings. `"plist"` or `"hklm"` stands for the MDM or OS-level policy. `"file"` covers managed settings files and drop-ins. `"parent"` means settings that an embedding host supplies. `"hkcu"` is the Windows HKCU registry value, when Claude Code selects it.

A source earns its place in the array by delivering at least one policy key. One that carries only control keys is omitted, as is one that Claude Code couldn't read, and the array is empty when no managed source delivers a policy key.

Being listed doesn't show that a source's keys apply, because the array also includes sources whose keys don't take effect under `first-wins`. For that reason, read it together with `managed_settings.source_behavior`, which reports the `managedSourcesBehavior` value that Claude Code read. The value is either `"first-wins"` or `"merge"`, and it is `"first-wins"` when no source sets the key. An event with sources `["remote", "file"]` and behavior `"first-wins"` therefore shows that both sources delivered policy keys and that the remote one ranks higher, without promising that the file's keys took effect.